Sofia maintains services in several programming languages. She has changed how the Anthropic SDK for Python behaves in one situation, and it occurs to her that users of Anthropic's libraries in other languages would still get the old behaviour. She asks whether that is her concern.

Under the CLAUDE.md contributor guide in `anthropics/anthropic-sdk-python`, it is. Among its pull request rules, the guide tells contributors to port behaviour changes to the other SDKs and to link the sibling PRs, meaning the pull requests that make the matching change in those SDKs.

Sofia makes the equivalent change in the other SDKs, opens a pull request for each, and links them from her Python pull request. The guide also asks pull requests to call out cross-SDK divergence, so she states any place where the SDKs differ.